**What "last quarter" means for an MYOB business**

When an owner on MYOB asks about "last quarter" or "FYTD" (financial year to date) without mentioning the calendar, the period is taken from the business financial year. Only an explicit request for calendar dates changes that reading. Claude looks up the financial-year dates a single time and applies those dates throughout the run. Both instructions come from the MYOB guidance in the report-builder skill, part of Anthropic's Small Business plugin.